**Can a colleague be copied on the record when I accept Anthropic's BAA?**

Yes, within limits. On Claude Models on Google Cloud (Anthropic managed), accepting the Business Associate Agreement (BAA) triggers an emailed record sent to the address entered during account setup. Before you accept, you can enter one additional address, and it must be in the same domain as the setup address. If the setup address uses a public email provider, no second address can be added.

Don't count on the email if any workspace has a customer-managed encryption key, because Anthropic might not send the record in that case. Download the BAA from the **HIPAA compliance** card in the Claude Console after you accept.